A background compaction swap is easiest to see with numbers. Background compaction is the Claude API beta in which a summary is requested while the conversation continues. Say the compaction request carried messages 1–5, and messages 6–8 were appended before the response returned. The swap removes messages 1–5 and puts the returned compaction block in their place. The resulting history has the block first, then message 6, message 7 and message 8, since those three were never part of the compaction request.